**What exactly breaks in organization webhooks while Anthropic can't use our customer-managed key? I'm writing a runbook.**

The scope differs by operation. In organization webhooks (beta on the Claude API), an endpoint "depends on the key" once your default workspace's customer-managed encryption key has encrypted any of its values. While Anthropic can't use that key:

- **Deliveries**, of every event type, fail for the endpoints that depend on the key.
- **Get and delete** requests fail for those same endpoints.
- **List** requests fail for all endpoints if even one endpoint depends on the key.
- **Create, update, and replace-secret** requests usually fail for all endpoints.

Failed requests usually return `500`. For the runbook, note that you can't delete a dependent endpoint during the outage, and creating a fresh one usually fails as well.